After an administrator removes an Opus model from the list, chats, tasks, scheduled tasks, projects, and Code sessions that used it continue on another Opus model of equal or newer version. With none available, or with `alwaysStartWithDefaultModel` at `true`, they go to the default model. Project chat threads differ in 20.24353.0 or later, trying the model saved in the project's settings first regardless of that setting. The same rule covers other families in Claude Desktop on third-party (3P) 20.10192.0 or later. The newest eligible model is used unless an entry carries the `isFamilyDefault` mark.